An HVAC service-report writer's secret store went read-only for maintenance just as a contractor's Claude tokens were renewed. The new tokens exist only in memory, and the engineer on duty considers running the renewal again once the store is back.

Under Linked billing (Claude Platform OAuth, in beta), that would send a refresh token that was already replaced, which can end the contractor's link. A failed write is never a reason to refresh again. Anthropic's Python refresh sample retries only the write, five attempts with exponential backoff, while still holding the connection's lock:

```python
for attempt in range(5):
    try:
        save_tokens(connection_id, tokens)
        return tokens.access_token, tokens.expires_at
    except OSError:  # your secret store's error type
        if attempt < 4:
            time.sleep(2**attempt)
```

If all five fail, it raises `RefreshOnHoldError` with the unsaved tokens in `new_tokens`. Store those when the store accepts writes. For every other cause of that error, `new_tokens` is None.